One short brevity instruction does as much for Claude Fable 5 as a list that names each wordy habit separately. Without steering, and especially at higher effort settings, the model can survey options it won't pursue, explain root causes at length, produce heavily structured PR descriptions, or write comments that narrate the next line. A prompt does not have to enumerate these, because a brief instruction steers most behaviors on this model.